Old versions in `/usr/libexec/claude-desktop-ssh`, the folder on a Linux host where administrators preinstall the remote server and Claude Code for Claude Desktop SSH remote sessions, should stay in place until two conditions both hold. First, every Claude Desktop device has updated. Second, nothing on the host still runs from the old files. One condition alone isn't enough: a device that hasn't updated yet still needs the old programs, and a fully updated fleet can still have processes running from them.